**Our investigator is confident a participant's symptom has nothing to do with the study device. Under the NIH/FDA template in the clinical-trial-protocol skill, can we leave it out of the reporting?**

That confidence is not a reason to omit it. According to the template in Anthropic's clinical-trial-protocol skill, the clinician's judgment about whether an adverse event relates to the study intervention (drug, biologic or device) is part of the documentation process, but it plays no role in deciding what is or is not reported in the study. The template also covers borderline cases: when there is any doubt about whether a clinical observation counts as an adverse event, the event should be reported.